**My advisor wants an evidence table with sources I can actually point to. I've heard the Consensus connector gives Claude a link for every paper it uses. True?**

That's correct. The Consensus connector for Claude can ground summaries, literature reviews, and evidence tables in citable sources, and it supplies a link to each paper on consensus.app. An evidence table is one of the three kinds of output that its marketplace listing names explicitly, next to summaries and literature reviews. When Claude builds a table or review on studies that Consensus returns, you and your advisor can follow the consensus.app link for a given paper to look at the study behind an entry.